Breaking one PDF into groups of pages can be done from the command line in a single step. The REFERENCE.md of the pdf skill in anthropics/skills, a document covering advanced PDF processing features, assigns the job to qpdf. Its example passes `--split-pages=3`, then the input file `input.pdf`, and last the output name `output_group_%02d.pdf`.

```bash
# Split PDF into groups of pages
qpdf --split-pages=3 input.pdf output_group_%02d.pdf
```